**GKE cluster, self-hosted Claude Managed Agents, old sandboxes everywhere. Exact cleanup commands before the egress gateway goes on?**

Copy any files that you need first. This cleanup permanently deletes the `/workspace` files of every session in the environment, including finished sessions. It is required because sandboxes from before the change can't start their workers afterward, and only an environment that has run no sessions can skip it.

```bash
kubectl -n cma scale deployment cma-dispatcher --replicas=0
kubectl -n cma delete sandboxwarmpools --all
kubectl -n cma delete sandboxclaims --all
kubectl -n cma delete sandboxes --all   # Google Kubernetes Engine (GKE) only
```

Run `kubectl -n cma get sandboxes,pods,pvc` repeatedly until it finds nothing. The dispatcher stays at zero replicas for now, and the later `helm upgrade` that turns on the sandboxes' side starts it again.